Why replace a working prompt that has Claude quote its evidence? A built-in Claude API alternative delivers the quoted passage in a `cited_text` field that is excluded from the output token count, which may lower costs where the old prompt requested direct quotes. Its references are also guaranteed to point to valid places in the documents you sent. And when Anthropic evaluated it against prompting alone, it had a significantly higher likelihood of selecting the most relevant quotes. The alternative with these three benefits is the citations feature.